**Do custom SPIFFE ID templates work with Claude's Workload Identity Federation? Ours in Idira Secure Workload Access doesn't resemble the examples I've seen.**

They work. A SPIFFE ID is the identity that Secure Workload Access (SWA) assigns your workload and carries in the `sub` claim of its JWT-SVID, a short-lived JWT. Work out which ID your template should produce for the workload and create the federation rule with that ID. Then confirm it: decode a JWT-SVID where the workload runs, never in a web-based decoder, and check that `sub` is the ID your rule matches. If an exchange fails with `match_subject_prefix` and `sub` belongs to your workload or its spiffe-helper, update `subject_prefix` to match it.